**Running your own logic at set moments in a Claude Code session**

You may want a formatter to run after each edit, a check to run when Claude tries to finish, or some action to fire as a session begins. Claude Code handles these cases with hooks, which attach to fixed points in Claude's loop, including just before and just after a tool call. Most often the thing attached is a shell command. It can instead be an HTTP POST to an endpoint, a call to a tool on one of your MCP servers, or a decision made by a model through a `prompt` or `agent` hook.